**Drafting an email to our Anthropic account team: what should I ask?**

*The people outside our company who use our product can't direct or prompt Claude. I'm unsure how the zero data retention (ZDR) setup for platforms fits us, and I can't tell whether we need one user profile or many.*

Your account team is the right place for that question. When end users can't direct or prompt the model, put three things in the email:

1. How the ZDR eligibility check applies to your product.
2. How to separate your traffic.
3. How many user profiles you need.

Classify each offering in your product as well. If the account team confirms that you have only non-promptable offerings, those offerings don't need the Platform Zero Data Retention terms.